**Q: When a planned practice conflicts with our privacy policy, doesn't the privacy-legal policy-monitor skill always just rewrite the policy to fit?**

It doesn't. In direct query mode, the policy-monitor skill from the privacy-legal plugin (anthropics/claude-for-legal) handles each conflict with three fields: a quote of what the current policy says, what the proposed practice does that conflicts, and a resolution. The resolution states which one needs to change and why. According to the skill, usually the practice adjusts to match the policy, or the policy gets updated to a defensible new position, so either side can be the one that moves. The skill also doesn't update the policy itself. It drafts suggested language and flags decisions, and a human reviews and approves every change.